**Q: Deleted a user group that had a Claude Code settings profile assigned. Does the profile still apply through it?**

It does not. Once a group with an assigned Claude Code managed-settings profile is deleted, the profile no longer applies through that group. The Claude Compliance API records this as `org_claude_code_managed_settings_assignment_deactivated`, which you can look up in the activity feed:

```
GET /v1/compliance/activities?activity_types[]=org_claude_code_managed_settings_assignment_deactivated
```

Don't confuse it with `org_claude_code_managed_settings_profile_deleted`. That other type records the deletion of a profile, while the deactivation type is triggered by deleting the group that the profile was assigned to.